**Right now I paste Claude's suggested fixes into my editor by hand. Does the API have anything more direct?**

Yes: the text editor tool. Anthropic defines this tool and its schema, and you offer it to Claude in a Messages API request under the name `str_replace_based_edit_tool`. With it, a supported model such as `claude-opus-5-6` can view, create and edit text files. Claude works on the files themselves instead of handing you a suggestion to copy, so it can debug, fix and improve them in place. Source code is the obvious target, but other text documents work too. The tool is client-side, which means your application carries out each file operation that Claude requests and reports the outcome back.